**The risk of changing the API version header from Python**

Incorrect types, along with other unexpected or undefined behavior, might follow when a developer overrides the headers that the Anthropic Python SDK sends by default. One such header names the Claude API version, and the SDK fills it in with the version for its own major version. If an override is needed, `Anthropic(default_headers={"anthropic-version": "My-Custom-Value"})` covers every request on the client, while passing `extra_headers={"anthropic-version": "My-Custom-Value"}` to a call affects just that request. The header being changed in both cases is `anthropic-version`.